An agent that can't find yesterday's files in `/workspace` hasn't necessarily lost them. When a Docker Compose deployment of self-hosted Claude Managed Agents has been returned to 0.16.x or an older release, the earlier files are absent because that release never mounts the session's volume. Look on disk instead: the session volume is still there, and you can copy the files that you need from it.